Halfway through typing a bug report into the Claude Code CLI, Fatima decides to say the rest aloud. She taps the space bar expecting a recording to begin and gets an ordinary space.

This is how tap mode in Claude Code voice dictation behaves. Tap mode starts recording with one tap of `Space` and stops with another, but when the prompt already has text, `Space` types a space so that messages can be composed normally. The exception is resuming a recording that stopped by itself and left unedited words in the prompt. Fatima typed her text, so to record she first sends the prompt or clears it.

Her teammate has the same symptom with a completely empty prompt. For him the fix is to run `/voice tap`, which turns tap mode on.